**Design Note: Matching the Prompt Template and the Dataset in a Claude Evaluation**

The prompt evaluation in the Claude Academy course "Claude with Google Cloud's Vertex AI" uses two different prompts in Python. One is the prompt under test. The other generates the test cases.

**The prompt under test.** Its first version is a plain f-string template with a single variable:

```python
prompt = f"""
Please provide a solution to the following task:
{task}
"""
```

**The data shape.** The `{task}` placeholder is filled from a dataset entry. The dataset is a JSON array in which each object has a `"task"` property describing what Claude should accomplish, for example "Create a Python function to extract the AWS account ID from an ARN".

**The generator prompt.** A function named `generate_dataset()` asks Claude to write those entries, and its prompt does four things:

- It explains that the dataset will evaluate prompts that generate Python, JSON or Regex for AWS-related tasks.
- It shows an example output array of `{"task": "Description of task"}` objects, which matches the field that the template consumes.
- It narrows the scope to tasks solvable with a single Python function, a single JSON object or a single regex, and to tasks that do not require much code.
- It states the quantity with the line "Please generate 3 objects."

**Model choice.** The generator produces test data rather than production output, so a faster model such as Haiku makes sense for this part of the workflow.